# How to read a Safety Case's flagged message from your own computer

A Safety Case is a case that Anthropic sends your organization to investigate and respond to. The Safety Cases API, a beta part of the Compliance API, lets you investigate by reading the flagged messages listed in the case's `transcripts` array, each one fetched by its `item_id`. These steps apply to Claude Platform and use the `ant` CLI with the Python SDK. You need the admin role in your Claude Console organization.

**1. Sign in with the read scope.**

```bash
ant auth login --profile flagged-messages --scope flagged_messages:read
```

From this point, `flagged-messages` is the active profile for every client on the machine. Its token can do nothing except read flagged messages, so any other request that picks it up fails.

**2. Clear variables that would override the token.** The CLI and the SDK take the token from your sign-in. Unset these two variables, along with any other variable that overrides the token:

```bash
unset ANTHROPIC_API_KEY ANTHROPIC_AUTH_TOKEN
```

**3. Retrieve the message.** Copy an `item_id` from the case's `transcripts` and pass it to `retrieve`. The client is constructed without a key.

```python
import anthropic

client = anthropic.Anthropic()

item = client.beta.compliance.review.items.retrieve("msg_01XFDUDYJgAACzvnptvVoYEL")

print(item.to_json())
```

Repeat the call for each entry in `transcripts`.

**4. Sign out.** Once the reads are done, log out of the profile:

```bash
ant auth logout --profile flagged-messages
```

Then switch back to the CLI profile you were using before. If `flagged-messages` was your only profile, run `ant auth logout --all` in place of the command above.